When someone using Anthropic's Deal Desk workshop app confirms a gated tool call, the finished solution sends a `user.tool_confirmation` event from `app/api/confirm/[id]/route.ts`. Sending a chat message or defining an outcome inline goes through `app/api/steer/[id]/route.ts` instead, as a `user.message` or `user.define_outcome` event. Both routes in the anthropics/cwc-workshops sample rely on the same Claude Managed Agents call, `events.send`.